**Two workspaces have the same user profile attached on Claude Platform. Is archiving one of them enough to delete the profile?**

No. Every workspace that has the user profile attached must be archived first. Until then, `DELETE /v1/user_profiles/{id}` is refused with a `400`.

You can archive through the Admin API, which needs admin access, or in the Claude Console. Treat it as a one-way step: archiving can't be undone, and it stops all requests through that workspace. Its files and message batch results also become unreachable, so take out what you need, and delete what has to be erased, from both workspaces before archiving either one.